Listeners registered more than once, or removed sooner than they should be, are the suspected cause when events in a Zoom Meeting SDK app for Unreal seem to behave at random. A developer seeing this symptom can check where the app attaches and detaches its listeners. The pairing of symptom and cause comes from the fast decision tree in the Meeting SDK Unreal 5-Minute Preflight Runbook, which ships in the partner-built Zoom plugin of Anthropic's knowledge-work-plugins repository.